**Q: Fingerprint mismatch after adding a CA to an MCP tunnel (Claude Enterprise). Tempted to have the Owner revoke everything under Certificates and start clean. Bad idea?**

Yes. Revoking a certificate authority (CA) that is in use makes requests fail, so clearing the whole list can break live traffic. The Owner should revoke only the row that was just added, then add `ca.crt` again.

To confirm the mismatch, have the Owner copy the full fingerprint from that new row on the tunnel's page. Compare it with the SHA-256 fingerprint of your local file, printed from the directory that holds `ca.crt`:

```bash
openssl x509 -in ca.crt -noout -fingerprint -sha256 | cut -d= -f2 | tr -d : | tr A-F a-f
```

Compare the two values again once the file has been re-added.